An unchanged output schema doesn't guarantee that the cached grammar survives. Picture an application on Claude Sonnet 5.5 that requests structured outputs and also supplies tools, then drops one tool from the request in a new release. The JSON schema is identical to before, yet the cached grammar is invalidated because the set of tools differs. On Claude 5.5 and earlier models, this is the tool-related trigger for grammar cache invalidation, and it applies to requests that combine the two features.